# Testing note: which field names should a mock of Claude telemetry destinations return?

A monitoring job polls the Claude Admin API for its telemetry destinations (the OTLP/HTTP endpoints that receive OpenTelemetry spans) and reads their delivery health. Its unit tests mock the responses, so the mock has to match what the real client gets.

**Rule for the mock.** The names depend on one request header, `anthropic-beta: telemetry-destinations-2026-08-11`. With it, requests keep working and return the beta's names. Without it, they return the new names.

```python
# Python test data: beta name -> name without the header
HEALTH_RENAMES = {
    "delivery_health.last_error": "delivery_health.traces.last_error",
    "delivery_health.last_success_at": "delivery_health.traces.last_success_at",
    "delivery_health.last_error_at": "delivery_health.traces.last_error_at",
}
DELETE_RENAMES = {"id": "telemetry_destination_id"}
```

The first mapping covers the three health fields, which gain a `traces` level. The second applies to the response to a delete request.

**Choosing per client.**

- Raw HTTP that sends the header: mock the beta names.
- An Anthropic SDK or CLI version released during the beta: mock the beta names, because these versions send the header.
- An upgraded SDK or CLI calling methods outside `beta`: mock the new names.
- An upgraded SDK or CLI still calling methods under `beta`: mock the new names too. Those methods remain available but no longer send the header.

The last case is where tests mislead. A mock keyed to the word `beta` in the call path keeps passing with old names while the real API answers with new ones. When you upgrade, move the calls out of `beta` and update the test data in the same change.